Before launching a self-hosted worker for Claude Managed Agents (beta) on a new host, prepare two things on disk. A directory has to be there already, and the worker's user has to be able to write to it. That directory is the worker's working directory, for example `/workspace`, which Python SDK code supplies to `EnvironmentWorker` with `workdir="/workspace"`.